To see what a city offers and narrow the choices to, for example, walking tours, museums, food experiences or free tours, a Claude user can ask about that city and then filter by type. The results arrive as an interactive carousel of top-rated activities, listed with price, duration and category. This browsing feature belongs to the Civitatis plugin in the Claude marketplace.